**Why a missing library is reported out loud**

A history search that says nothing gets read as "no recurrence," even when the real cause is that nothing could be searched. To prevent that misreading, Claude is instructed never to go quiet when the quality document library is unavailable, and to use the words "no searchable history available" at the history search, step 3. The rule comes from the degradation table of `inspection-to-capa`, a skill in Anthropic's Claude for Manufacturing plugin.